A systems administrator at an architecture firm is drawing a diagram of a proposed setup. The firm already has its own Amazon Bedrock, the designers would like to use Claude through an app on their computers, and she needs to know where to draw the arrows for what they type and what comes back.

With Claude Desktop on Amazon Bedrock, the arrows point to the firm's own Bedrock. Anthropic describes this option as the Claude desktop app pointed at the customer's own Bedrock, so prompts (what users send) and outputs (what Claude returns) stay inside the customer's AWS boundary.

The designers work in the desktop app, and the firm's Bedrock is what the app connects to. Anthropic presents Claude Desktop on Amazon Bedrock as one of four paths in its on-demand webinar "Enterprise Transformation with Claude on AWS: Paths to Production".